**Q: What would TRES Finance ledger links look like for a quarter's failed transactions with no fiat value, and for a couple of wallets across all time?**

Both appear as worked examples in the tres-ledger-link skill of the TRES Finance plugin for Claude Code. Failed transactions missing fiat in Q1 2026 combine `fromDate`, `toDate` and `dateType=Custom%20date` with two boolean filters:

```
https://<subdomain>.tres.finance/ledger?fromDate=2026-01-01&toDate=2026-03-31&dateType=Custom%20date&failedTransactions=true&missingFiat=true
```

For the all-time view of two specific wallets, the URL carries no dates. It uses `dateType=All%20time` and comma-joins the wallets' numeric database IDs in `internalAccounts`, the filter for org-owned wallets:

```
https://<subdomain>.tres.finance/ledger?dateType=All%20time&internalAccounts=12345,67890
```